**When Claude can't reach a system that you can**

Being able to open a tool yourself says nothing about whether Claude can open it from a Slack channel, because grants belong to channels and not to individuals. A failure to reach something means this channel lacks the grant. You can try a different channel that has it, or ask an Owner or Claude Tag admin of the Claude organization to add it. To see where a channel stands, send Claude Tag this question:

```
@Claude what can you access from this channel?
```